**Q: My subagent worked in its own isolated worktree. After it finishes, how do I find that directory and branch from TypeScript Agent SDK code?**

Read `worktreePath` and `worktreeBranch` on the `AgentOutput` whose `status` is `"completed"`. If Claude Code kept the subagent's isolated worktree, `worktreePath` tells you where to find it. `worktreeBranch` gives the worktree's branch and is present when Claude Code created the worktree with git. Both fields are optional, so check each one separately:

```typescript
import type { AgentOutput } from "@anthropic-ai/claude-agent-sdk/sdk-tools";

function showWorktree(result: AgentOutput) {
  if (result.status === "completed" && result.worktreePath) {
    console.log(result.worktreePath, result.worktreeBranch ?? "no branch");
  }
}
```

The published type omitted both fields before v2.1.207.